**Q: PR Steward keeps complaining about where it runs. Which of these environment errors needs an Owner?**

Claude Code's PR Steward posts three comments of this kind on a GitHub pull request, and two of them go to an Owner of your Claude organization:

- `your Claude organization hasn't picked where it runs yet`: an Owner selects an environment for PR Steward, and then someone comments `@claude steward`.
- `it can't use the environment that your Claude organization picked for it`: an Owner selects another environment, followed by the same `@claude steward` comment.
- `Claude PR Steward couldn't start on this pull request because the setup script`: someone who can edit the environment that PR Steward runs in fixes its setup script, and then you start PR Steward again.